# Self-check: true or false on certificates for Claude Enterprise MCP tunnels

Each statement concerns the tunnel stack that you deploy for an MCP tunnel in Claude Enterprise. CA stands for certificate authority.

**1. "Using your own certificates always means creating both a CA and a server certificate."**
False. You always create the CA. The server certificate for the stack's proxy is optional, although certain situations require it.

**2. "Two clusters installed with setup tokens can be made to share one CA."**
False. A setup token doesn't allow a CA to be shared across clusters. If several clusters are to use a single CA, use your own certificates.

**3. "A deployment that can hold a setup token but can't be given access to `api.anthropic.com` should use your own certificates."**
True. Being unable to provide either one, the token or the access, is reason enough.

**4. "Your own certificates are the right choice for every install."**
False. Four reasons point to your own certificates:

- The deployment can't receive a setup token or access to `api.anthropic.com`.
- The CA key has to be kept out of the deployment.
- The stack is deployed with `kubectl apply` or Kustomize.
- Several clusters should share one CA.

If not one of them describes your install, use a setup token.

**5. "All four reasons demand your own server certificate."**
False. Two of them do: keeping the CA key out of the deployment, and deploying with `kubectl apply` or Kustomize.

**6. "A team with one Helm-deployed cluster, a setup token, access to `api.anthropic.com` and no objection to the CA key being in the deployment should pick the setup token."**
True. None of the four reasons is present.